Priya, an IT administrator at a publishing house, wanted to stop developers' automations from posting to web addresses. She left the managed list of permitted addresses empty and assumed the matter was closed. In Claude Code those automations are hooks, and the list is `allowedHttpHookUrls`. Her assumption fails because entries in `allowedHttpHookUrls` merge across settings files, so a developer can add a URL to an empty managed list.

The managed setting that decides which hooks run is `allowManagedHooksOnly`, so that is the key Priya needs to look at. Together, `allowManagedHooksOnly` and `allowedHttpHookUrls` are the managed controls for hooks as a path that can carry session content off a machine. Three OpenTelemetry events from Claude Code record hook activity for her audit: `hook_registered`, `hook_execution_start` and `hook_execution_complete`.